Kenji wants to hand out Claude access to three divisions of a housing authority, but the **Seats** page in the Claude for Government tenant admin portal gives him nothing to distribute. He suspects that he skipped a setting.

The Readiness page (**Settings > Readiness**) explains it through the check **Configure the seat pool**. When this check is unfinished, no billing account has a seat pool yet, so the **Seats** page has no seats on Anthropic-managed tiers for the tenant administrator to distribute. Anthropic configures the pool, so Kenji's move is to contact his Anthropic representative.

The divisions have another route in the meantime. Even without a pool, organizations in the tenant can still give their users seats on any self-managed seat tiers that they create themselves.